How long has the oldest work item been waiting? For self-hosted Claude Managed Agents (beta), `GET /v1/environments/{environment_id}/work/stats` answers with that item's timestamp, covering both unclaimed items and items claimed without acknowledgment yet. Code must handle the case where nothing qualifies: Go returns `""`, Java `Optional.empty()`, Ruby `nil`, Python and Rust `None`, and the raw JSON `null`. The field is `oldest_queued_at`, written `oldestQueuedAt` in Java and PHP and `OldestQueuedAt` in C# and Go.